**Q: I want frame rate updates in my Zoom Video SDK web app. I figured `video-dimension-change` would include them. Does it?**

It doesn't. In the Zoom Video SDK for Web, `video-dimension-change` fires when received video dimensions change, and its payload holds only `width`, `height` and `type: 'received'`. Frame rate appears in `video-detailed-data-change`, which fires when video quality details change. That payload has a `userId` plus four optional fields: `width`, `height`, `fps` and `quality` (of type `VideoQuality`). Since `fps` is optional, a given payload may lack it. The events reference in the partner-built Zoom plugin for Claude shows both:

```typescript
client.on('video-dimension-change', (payload: {
  width: number;
  height: number;
  type: 'received';
}) => {});

client.on('video-detailed-data-change', (payload: {
  userId: number;
  width?: number;
  height?: number;
  fps?: number;
  quality?: VideoQuality;
}) => {});
```